**Fixed agent team or spawned subagents?**

Several agents can work asynchronously in more than one arrangement: their number can be fixed at N, with peer messages passing through a shared hub, or async subagents can be spawned dynamically. To see just the messaging and lifecycle mechanics of each design, stripped of everything else, read the June 2026 recipe in the Claude Cookbook called "Async multi-agent orchestration".